# Triage table: four audit findings that are not preserved-thinking bugs

An engineer auditing a Claude API agent compares consecutive HTTP requests to find out what could invalidate replayed `thinking` blocks. The relevant test is the preserved-thinking *prefix check*: when a `thinking` block comes back to the API, its `signature` lets the API confirm that the conversation before the block is unchanged. Many visible differences fall outside that test. The table sorts four common findings.

| Finding | Verdict | Condition |
|---|---|---|
| The `tools` array lists the same tools in another order | Fine | Tools are compared as a set keyed by name, so each definition must itself be unchanged |
| An image or document URL carries a new signature or was rotated | Fine | The new URL must serve the same bytes |
| The API compacted the context, applied context editing, cleared thinking or injected its own text | Fine | The change was made server-side by the API |
| A request header differs | Usually fine | See the exception below |

Server-side changes pass because the check runs against the request as the client sent it. Whatever the API adds or rewrites on its own side, server-side compaction included, is outside the comparison.

Headers need a second look. They are not part of the compared prefix, with one exception: a beta that causes the API to inject a tool server-side, such as code execution or the web-search fallback. Turning on such a beta alters the tool set even when the two request bodies match exactly, so an audit that diffs only bodies will not see the cause.

Findings marked fine stay out of the audit report, or go into a single "checked, fine" line.